`sandbox.excludedCommands` is the Claude Code fix on Linux and WSL2 for a sandboxed command that can't reach a server on localhost. On those platforms, Bash sandboxing gives each sandboxed command a localhost separate from your computer's. Adding a pattern for the command to this list lets it run unsandboxed. It then has the same access to files and hosts that you do, so the pattern should be narrow. macOS uses `sandbox.network.allowLocalBinding` for this problem.